# Why Location Matters: The Early Reachability Audit

The Claude Security plugin for Claude Code, kept in the anthropics/claude-plugins-official repository, includes a skill called attack-surface-analysis, which runs as a pipeline. Stage 2 of that pipeline is the Early Reachability Audit, defined in `early-reachability-audit.md`, and the rules in the skill's SKILL.md bind in it. The stage directs Claude to map sensitive and complex code paths that can be reached pre-authentication, 0-click (with no action by the victim), or before the protocol state transition that should gate them, whatever configuration a path requires.

The audit's premise is that the consequence of a bug is set less by the bug than by where it sits. A defect in a handler that an unauthenticated attacker drives with one unsolicited message is critical. The same defect is minor when only an authenticated peer, deep in an established session, can reach it.

To make position measurable, the audit sorts every path against three boundaries: authentication, interaction and protocol state. A path that is reachable before one of these boundaries is called "early" against that boundary, and each path is classified by the boundaries it is reachable before.

What the stage produces is a ranked audit inventory together with its findings, supported by proven traces. It does not produce gates or patches. Much of the code it maps is in use and must stay reachable early, so that code can only be audited, not moved. The ranking in the inventory says where that audit effort goes first.